Keeping a tool's name while updating its schema or description is a harder case than adding or withdrawing a tool. With preserved thinking on Claude Fable 5.1, the Claude API checks replayed `thinking` blocks against the tools that were sent, so a definition rewritten in place fails the match. Exactly one append-only path exists for a same-name update: deliver the new definition inside a `tool_addition`. That path is available only when the `inline-tools-2026-09-15` beta is in use.